At a regional bus operator, Helen, a Primary Owner on a Claude Enterprise plan, is about to keep Claude away from messages carrying one Microsoft tag. She wants the help desk to have a quiet morning afterward, without complaints that Claude stopped working on ordinary received mail.

Order matters when she turns on sensitivity label blocking, the feature that stops Claude for Excel, PowerPoint, Word, and Outlook from reading content with chosen Microsoft Purview sensitivity labels. Claude for Outlook reads a received email's label through Microsoft Graph, and checking email labels needs a Microsoft 365 admin to grant Microsoft Graph consent.

Helen should have a Microsoft 365 admin grant that consent first, and only then block a label in Claude Organization settings. If she blocks a label before consent is granted, received email shows "Can't check this email's label" in the Claude for Outlook task pane.